**A strict tool or an output format can leave you without a token**

An application sends `"resumption": {"type": "enabled"}` on a request that also has an output format, and the response stops with no resumption token to send back. This outcome is possible by design: requests of this kind, like those with a strict tool, have fewer points at which they can pause. Client code should check for an `available` token before trying to continue. The limitation belongs to Resumable Messages, in beta on the Claude API.